**I was planning to read the agent's output straight out of the Managed Agents webhook body. That's in there, right?**

It isn't. Webhook payloads in Claude Managed Agents are thin and carry IDs only. What Anthropic POSTs to your HTTPS endpoint is a notice of a session state transition, so the agent's text and tool results are not in the body. To read the session's events, call the paginated list at `GET /v1/sessions/{id}/events` or open the stream at `GET /v1/sessions/{id}/events/stream`.

Two more details matter for setup. The payloads are HMAC-signed, and the webhook itself is registered in the Console. Your endpoint needs to be served over HTTPS.